The dcf-model skill in Anthropic's anthropics/financial-services repository, which builds discounted cash flow (DCF) models for equity valuation, names five common errors in calculating WACC, the weighted average cost of capital. These are mixing book and market values in the capital structure, incorrectly using equity beta instead of asset (unlevered) beta, applying the wrong tax rate to the cost of debt, choosing an incorrect risk-free rate, and failing to adjust for whether the company has net debt or net cash. For the risk-free rate, the skill says the current 10-year Treasury must be used.